The Recon Agent, Outtake's long-running cyber investigator on Claude, was built in roughly four stages, according to Anthropic's July 2026 article. Step 1 was to become the expert first. Step 2 was to prototype in Claude Code. Step 3 was to graduate to a production-grade harness, the Claude Agent SDK, where a harness means an environment of memory, tools, skills, and guardrails around the agent. Step 4 was to build a tight iteration loop driven by evals. Each stage progressively handed investigative judgment to the agent.